A weekend-events guide serves readers in Los Angeles, and its developer has been appending the city name to every query in the hope of telling the search tool where the audience is.

The `web_search` tool in Claude Managed Agents accepts a `user_location` setting on its `configs` entry in `agent_toolset_20260401`. The object has `"type": "approximate"` plus the optional fields `city`, `region`, `country` and `timezone`, and at least one of those four must be present. `country` takes a 2-letter uppercase ISO 3166-1 code, and `timezone` takes an IANA name:

```json
{
  "type": "web_search",
  "name": "web_search",
  "enabled": true,
  "user_location": {
    "type": "approximate",
    "city": "Los Angeles",
    "country": "US",
    "timezone": "America/Los_Angeles"
  }
}
```

An object with only `type` does not meet the requirement. `user_location` belongs to `web_search` alone and is not a `web_fetch` setting.